**`tools` and `mcp_servers`: the only mutable agent fields**

`tools` and `mcp_servers` are the only parts of the agent that can change once a Claude Managed Agents (beta) session has been created. The `model`, `system` and `skills` values cannot be altered by a later update. A session can still differ from its agent in those three fields, provided the different values are passed as agent configuration overrides in the call that creates the session.